**The record that Claude Desktop keeps between launches**

A bootstrap server is an HTTPS endpoint that an organization hosts to authenticate each user and return that user's Claude Desktop configuration as JSON. The app holds the full response in memory and doesn't save it for the next launch. Each device instead keeps a small record drawn from the last response it applied. At the next launch, the settings in that record are in force until the app applies a new response. Signing out of Claude Desktop deletes the record.

When the response sets them, these values are among those that go into the record:

- The deployment's identity: `deploymentOrganizationUuid` and `deploymentDisplayName`
- The telemetry switches: `disableEssentialTelemetry` and `disableNonessentialTelemetry`
- `disableDeploymentModeChooser`, `microsoftAuthBroker`, `modelCatalogUrl`, and `quickEntryDefaultShortcut`
- Some restrictions that the response turns on, such as `isLocalDevMcpEnabled` set to `false`

Much of the response is never written to the record. It contains no credentials and no MCP servers, and it omits other lists, such as the folders that the app may use. Whether the Claude and Code tabs are available isn't stored. Inference provider settings are absent too, with two exceptions that are marks and not settings: one notes that the server named an inference connection that differs from the device's own, and the other notes that the server named the Claude API as the provider.

Because a sign-out removes the record, it can't guarantee that a setting is active early. An administrator who needs one of the recorded settings to apply before the app gets a response should also set it in the device's own configuration.